An SSH remote session in Claude Desktop runs the Claude Code engine on the SSH host. Because the engine lives on the host, Claude can keep working while the user's device sleeps, while the SSH link is down, or while Claude Desktop is closed. Some tool calls still need an answer from Claude Desktop, and those calls wait or fail until the app is connected again.